**Ingestion as the sizing deadline**

Ingestion is the point where a tool result, document or image enters the application, before any Claude API request has carried it. All sizing happens there: truncating output, downscaling an image, counting a document's tokens. Once the first request includes the content, the client never alters it again. The reason is preserved thinking, under which models such as Claude Fable 5.2 accept a replayed `thinking` block only when the preceding messages match what was originally sent.